**Q: Is there anything in Anthropic's plugin repos that shows how to display someone else's shared screen in a Windows app built on Zoom?**

Yes. Anthropic's knowledge-work-plugins GitHub repository contains the Zoom plugin, a partner-built Claude plugin for planning, building and debugging Zoom integrations. Among its files is a Windows guide to screen share subscription in the Zoom Video SDK, at `partner-built/zoom-plugin/skills/video-sdk/windows/examples/screen-share-subscription.md`.

The guide explains why subscribing to a screen share differs from subscribing to video, and it gives C++ code for two approaches. With the Canvas API, which the guide recommends, the SDK renders the shared screen directly to your window handle. The Raw Data Pipe, marked as advanced, is for apps that process the shared screen frames themselves.